**The update call for a mounted GitHub repo wants some resource ID as its first argument. I only ever passed a URL and a mount path, so where does that ID come from? (Claude Managed Agents, Ruby)**

Ask the session for its resources. Calling `client.beta.sessions.resources.list(session.id)` returns a listing whose `data` holds the mounted entries, and the repository's entry carries the `id` that you need. The snippet below takes the first entry with `listed.data.first.id`. That is only one way to choose, so if the session has other resources, pick the entry for the repository you mean. A memory store entry has no `id`.

```ruby
listed = client.beta.sessions.resources.list(session.id)
repo_resource_id = listed.data.first.id

client.beta.sessions.resources.update(
  repo_resource_id,
  session_id: session.id,
  authorization_token: "ghp_your_new_github_token"
)
```